# How to update a vault credential on Claude Platform on AWS

These steps rename a credential stored in a vault and set its metadata with curl, using the beta Update a Credential endpoint on Claude Platform on AWS.

1. **Build the URL.** Requests go to `aws-external-anthropic.$AWS_REGION.api.aws` in place of `api.anthropic.com`, so your AWS region is written into the host name. The path after it is `/v1/vaults/$VAULT_ID/credentials/$CREDENTIAL_ID`.
2. **Sign the request.** Authentication is AWS SigV4 signing, with no Bearer API key. Give curl `--aws-sigv4 "aws:amz:$AWS_REGION:aws-external-anthropic"`, pass the access key ID and secret access key through `--user`, and send the session token in the `x-amz-security-token` header.
3. **Name the workspace.** Add the header `anthropic-workspace-id` with the value of `$ANTHROPIC_AWS_WORKSPACE_ID`. The same call on Google Cloud (Anthropic managed) does this differently, carrying the workspace ID inside the URL path.
4. **Add the version and beta headers and the JSON body.**

The complete command:

```bash
curl https://aws-external-anthropic.$AWS_REGION.api.aws/v1/vaults/$VAULT_ID/credentials/$CREDENTIAL_ID \
    -H 'Content-Type: application/json' \
    -H 'anthropic-version: 2026-10-21' \
    -H 'anthropic-beta: managed-agents-2026-04-01' \
    --aws-sigv4 "aws:amz:$AWS_REGION:aws-external-anthropic" \
    --user "$AWS_ACCESS_KEY_ID:$AWS_SECRET_ACCESS_KEY" \
    -H "x-amz-security-token: $AWS_SESSION_TOKEN" \
    -H "anthropic-workspace-id: $ANTHROPIC_AWS_WORKSPACE_ID" \
    -d '{
          "display_name": "Example credential",
          "metadata": {
            "environment": "production"
          }
        }'
```

Notice that `$AWS_REGION` is used twice, once in the host and once in the signing string. A `display_name` takes 1 to 255 characters. The `metadata` value is a patch: a string upserts a key, null deletes it, and keys you leave out are preserved.